`processed_emails.json` is a file created by the Accounting Email Listener, the Python script in the email-agent demo of anthropics/claude-agent-sdk-demos that applies a 'finance' label to accounting mail in Gmail. It stores the IDs of emails that have already been processed, which lets the listener avoid labeling the same message twice. When tracking of processed emails seems wrong, this file is the place to check.